A volunteer coordinator at an animal shelter, Devin, is talking with Claude about next month's shifts when he remembers that two new volunteers need to be added to his roster and one phone number has changed. The roster lives in Airtable, and he would rather not switch windows and lose his place.

According to its listing in the Claude marketplace, the Airtable connector for Claude covers this case. The listing says users can ask questions about their data, create and update records, and analyze the data, all through conversation. It also says they can make quick updates to Airtable without leaving the chat. For Devin, adding the two volunteers means creating records, and fixing the phone number means updating one. He describes both changes in the same conversation, and he can ask a question about the roster there too.